A procurement manager has forty suppliers to look up, one short news summary each. The lookups are unrelated, and he does not want findings about one company to color the write-up of another.

The stateless `query()` function in the Python Claude Agent SDK matches that need. Each call starts with no memory of earlier calls, which suits three cases: one-off questions where context doesn't matter, parallel processing of independent research tasks, and work that needs fresh context every time. His developer makes one call per supplier:

```python
from claude_agent_sdk import ClaudeAgentOptions, query

async def research(supplier):
    messages = []
    async for msg in query(
        prompt=f"Summarize recent news about {supplier} with links.",
        options=ClaudeAgentOptions(model="claude-opus-5-5", allowed_tools=["WebSearch"], setting_sources=[]),
    ):
        messages.append(msg)
    return messages
```

Since no call depends on another, they can run in parallel. Follow-up questions that build on a result call for `ClaudeSDKClient` instead, because it keeps conversation history.